**Q: Our endpoint firewall allows outbound SSH for `Claude.exe`. After an update, SSH sessions from Windows fail to connect. Shouldn't Claude Desktop fall back to its own SSH library?**

**A:** It doesn't fall back. In third-party (3P) deployments, Claude Desktop v4.16336.0 (2026-11-03) changed which program opens SSH connections from Windows over OpenSSH, which that release made the default. The program is `ssh.exe`, not `Claude.exe`. If `ssh.exe` starts but can't reach the network, the connection fails and the built-in library does not step in. Wherever a firewall or endpoint rule allows SSH by program, allow `ssh.exe` too.